The model-update skill belongs to the earnings-reviewer agent plugin in Anthropic's GitHub repository anthropics/financial-services, where its file is `plugins/agent-plugins/earnings-reviewer/skills/model-update/SKILL.md`. Its job is to bring a financial model up to date when new data arrives, whether that data is quarterly earnings, management guidance, macro changes or revised assumptions. Having taken in the new data, the skill adjusts estimates, recalculates valuation and flags material changes.